A company sells a contract-drafting tool to law firms and runs Claude from its own Google Cloud project. Its engineers want any prompts and responses that are retained to sit in storage the company owns.

Anthropic offers a platform setup for this: Enterprise Frontier Safeguards (EFS) on Claude models on Google Cloud (Google managed). A platform here means a company that serves Claude to its own customers, called end customers, from a Google Cloud project. The law firms are the end customers. With EFS on, retained prompts and responses are stored in a Cloud Storage bucket in the platform's own project.

EFS is in beta, a stage that Google Cloud labels Preview. The company gets access and sets up storage once, and then onboards each end customer individually.